**Inferred contacts in outreach-composer**

Outreach-composer, an outreach-writing skill in Anthropic's small-business plugin, has a specific rule for contacts marked "inferred": Claude must never send to one without flagging it separately. The skill explains the risk in terms of bounces. At volume, bounced messages damage the owner's sending domain for months, and that damage reaches the owner's real customer mail, not only the prospecting campaign.